**"Your label sheet is ready," with nothing attached**

A craft brewery's inventory tool asks Claude to build a printable sheet of keg labels. Sometimes the reply announces success while the app has no file to offer.

With Claude's code execution tool, files are delivered through `$OUTPUT_DIR`, the directory captured after each `bash_code_execution` command. The tool's description already instructs Claude to share files by copying them there. However, the result's `content` list, which holds the captured `file_id` entries, goes to the application and is not passed to Claude. Claude therefore cannot check delivery from that list.

When an application must receive a file, the prompt should ask Claude to copy it into `$OUTPUT_DIR` and list that directory within one command:

```bash
python /tmp/make_report.py && cp /tmp/report.pdf "$OUTPUT_DIR/" && ls "$OUTPUT_DIR"
```

The `ls` output then confirms the capture. Both steps belong in the same command because every call gets a new, empty directory.